**Q: Growth-pulse revenue colors. What are the cutoffs?**

The growth-pulse skill in Anthropic's small-business plugin compares revenue two ways in its channel trend view, and each comparison has its own default cutoffs.

Against the prior period, revenue is green when flat or growing, yellow when down 0% to 10%, and red when down more than 10%.

Against the same period last year, green requires growth of 10% or more. Anything from down 5% to up 10% is yellow, and a fall of more than 5% is red.

Flat revenue is therefore green on the first comparison but yellow on the second. The skill's thresholds file calls these small-business defaults that should be tuned to the owner's actual targets.